**`organization_compliance_restricted`**

`organization_compliance_restricted` is an `error_code` that appears in `error.details` of a 403 response from the Compliance API's Retrieve remote session messages endpoint (`GET /v1/compliance/apps/sessions/remote/{claude_remote_session_id}/messages`). It means that an organization's compliance settings do not allow its remote sessions to be read through the Compliance API. The organization in question can be the session's or the key's own. A retry does not help until those settings change.